Invoices in a small accounting app are cached on disk under meaningless temporary names. When the Ruby backend uploads one to the Claude API, the developer wants to pick the name that goes with it and to state what kind of content it is. The current workaround copies each file to a new path first.

The Anthropic Ruby SDK removes that step with `Anthropic::FilePart`, a wrapper around file contents that controls the file name, the content type, or both. The wrapped object is passed as `file:` to `anthropic.files.upload`.

```ruby
anthropic = Anthropic::Client.new
file = Anthropic::FilePart.new(File.read("/path/to/file"), filename: "/path/to/file", content_type: "...")
file_metadata = anthropic.files.upload(file: file)
puts(file_metadata.id)
```

The developer replaces the `filename:` value with the desired name and the `"..."` placeholder with the content type. A `Pathname` can also send a file name, but `FilePart` is the form for choosing it.